Five areas make up a developer handoff in the guidance that Anthropic's design plugin gives Claude. Three of them are kinds of specification: visual, interaction and content. The remaining two are edge cases and accessibility. This grouping appears under "What to Include" in the `design-handoff` skill, which is published in the anthropics/knowledge-work-plugins repository on GitHub and generates handoff documentation from a design.